**Planning throughput for flagged message reads**

*We're on Claude Models on Google Cloud (Anthropic managed) and want three workers saving flagged messages in parallel. What rate should we design for?*

Design for 40 message reads per minute in total. On Claude Models on Google Cloud (Anthropic managed) and on Claude Platform on AWS, the beta Safety Cases API applies that limit to your organization, so three workers share the same 40. Reads above the limit return a 429 error.

Pace the workers, but start promptly. Flagged messages expire at most 28 days after their own `created_at`, an open Safety Case doesn't extend that time, and a message can stop being readable earlier. Read and save each message as soon as the Safety Case arrives.